Agent simulations combined with monitoring are what Raindrop offers as a destination for Claude traces. A team looking instead for an agent engineering platform would turn to LangSmith, and one wanting active observability for its agents would turn to Braintrust. Anthropic lists these three agent-focused products among its partners for OpenTelemetry tracing, the vendor-neutral tracing that the Claude API and the Anthropic SDK support. Other platforms that accept the OpenTelemetry Protocol (OTLP) can receive the traces too.